# Draft help-center article for a product that offers Linked billing

*A vendor of meeting-notes software wrote this text for its customers. Linked billing is a beta feature of Claude Platform OAuth on the Claude API.*

**Paying for Claude usage through your own organization**

Before you start, we create a user profile for you, which is a record in our Claude organization that stands for your company.

1. Ask someone with the Admin or Billing role in your Claude organization to click **Link your Claude organization** in our product.
2. That person approves our app on Claude's approval page.
3. They can also set a monthly spend cap for our app. The cap is optional.

You link once. Afterward our back end sends your requests as our app's operator service account, a non-human account in our organization, and we mark on each request whether you or we pay.

**What will it cost?** Anthropic charges the requests marked as yours to your Claude organization, not to ours, and prices them at your own rates. The Linked Billing Beta Terms describe how you are charged: https://www.anthropic.com/legal/linked-billing-terms.

**What limits my spending?** Two ceilings apply. One is the monthly spend cap you set for our app. The other is the monthly spend limit of your whole organization. Once either is reached, the Claude API refuses requests billed to you.

**What if the colleague who approved the app leaves?** Nothing needs redoing. Approval creates a connection between your Claude organization and the user profile we hold for you. Your organization owns that connection, not the individual approver, so it remains after their departure.